**Q: The core MCP auth flow doesn't quite fit what I need. Are there other mechanisms, and where are they listed?**

There are. The Model Context Protocol (MCP) has several authorization extensions, which define additional authorization mechanisms beyond the core protocol. The supported ones are listed in the MCP Authorization Extensions repository at https://github.com/modelcontextprotocol/ext-auth.

The MCP authorization specification, version 2026-07-28, gives the extensions four properties:

- **Optional:** an implementation chooses whether to adopt them.
- **Additive:** they add capabilities while preserving core protocol behavior.
- **Composable:** several can be adopted at the same time.
- **Versioned independently:** they follow the core MCP versioning cycle but may adopt their own versioning as needed.

Check the repository to see whether one of the extensions matches your case.